# Round Trips and Scripts: Two Ways Claude Calls Tools

Standard tool use in the Claude API proceeds one step at a time. Claude calls a tool, the result is placed in Claude's context, Claude reasons about it, and only then does it issue the next call. Each of these cycles is a round trip. A task that needs a long chain of calls pays for every cycle in latency and in tokens, although most of the intermediate data is never needed again.

Programmatic tool calling is the server-side alternative. Claude composes the calls into a script, and the script runs in the code execution container. Whenever the script invokes a tool, three things happen in order:

1. The container pauses.
2. The tool call executes.
3. The result goes back to the running code.

The third step is what separates the two approaches, because the result does not enter Claude's context. The script handles it with normal control flow, and Claude receives only the final output.

Consider a task that looks up many order records and reports the few that are overdue. Under standard tool use, every record lands in the context window as its call completes. Under programmatic tool calling, the script fetches the records, discards those that are on time, and hands Claude the short list.

Two conditions point toward programmatic tool calling: many tool calls must be chained, or intermediate results are large and should be filtered before they reach the context window.